An engineering director with a fixed headcount has an aging billing system, a long list of postponed fixes, and a sales team asking for faster releases. If a coding agent freed up his developers' hours, he wonders, what would companies in his position do with them?

IDC reported on this in its Business Value Solution Brief for Claude Code, a study that Anthropic sponsored and described on December 3, 2026. The four U.S. enterprises that IDC interviewed were under sustained pressure on three fronts: shipping software faster, modernizing aging systems, and doing more with the engineers they had. According to IDC, each of the four took the capacity freed by Claude Code, Anthropic's coding agent, and redirected it into work such as backlog, technical debt, modernization, and experimentation. That list gives the director four candidate destinations for any hours that his own team recovers.